**For metrics, I want to count server-side calls left incomplete when a response stops with `tool_use`. Is there a status property to read?**

The Claude API provides no marker for this, so you work it out by matching IDs. Collect the `id` of each `server_tool_use` block (a call to a tool that Anthropic runs), then look for a result block in the same response whose `tool_use_id` equals it. For example, a `web_search` call pairs with a `web_search_tool_result`. Any call without a match is unfinished.

Apply the same test to `mcp_tool_use` blocks from the MCP connector, which behave the same way. Don't count every server call in the response: those whose result block is already present are complete and need nothing from you.